Two scripts in a documentation-site generator each append entries to one index file. Some runs finish with entries missing. The developer had assumed that the platform would queue calls that touch the same file.

In Claude Managed Agents (beta) with async tools, the agent's scripts make tool calls, and those calls can run at the same time even when they change the same files. A safer design has each script write its own file and merges them in one later step.

The opposite assumption is also unsafe, because the API doesn't guarantee that any two calls overlap. A design in which one call blocks until a second call sends it a signal depends on both running together, which may not happen. The generator should give the right result whether its calls overlap or run one after another.